Developers looking for official Zoom webhook sample code on GitHub have four choices by type. For Node.js there is `zoom/webhook-sample`, and for PostgreSQL there is `zoom/webhook-to-postgres`. Go with Fiber is covered by `zoom/Go-Webhooks`, and header auth by `zoom/zoom-webhook-verification-headers`. These four are the repositories marked as official, by Zoom, in the `setup-zoom-webhooks` skill of the partner-built Zoom plugin for Claude.